**`product_surface` values in a project-filtered list**

`product_surface` identifies the product that created a remote session, and it varies in results of the Claude Compliance API `project_ids[]` filter (Claude Enterprise, new projects experience). The project's conversation and threads show `claude_projects`. Sessions that moved in from a classic project, most of which are returned, keep their own value, such as `cowork_remote`. So do scheduled task runs with their own session, and a Claude Code scheduled task run shows `null`.